A utility billing portal has a Java backend and a C# admin tool, and its engineers disagree about when the account assistant locks in which edition of its meter-reading helper to call. One claims that any edit to the assistant refreshes it.

Claude Managed Agents (beta; send the `managed-agents-2026-04-01` header) sets those versions at two points. The helper is referenced in a `predefined_agents` list under `subagents` or `workflows`, spelled `predefinedAgents` in Java and PHP and `PredefinedAgents` in C# and Go. The referenced versions are set when the listing agent is created, and set again whenever an update to the listing agent includes that list.

So an edit to the assistant's `system` prompt alone leaves the references where they were. Updating the helper leaves them alone too, and a reference that omits `version` is fixed to the latest version at the time it is set.